**Would promoting someone from `user` to `developer` unlock more files?**

*An analyst on our self-hosted Claude Managed Agents server wants to open documents that other people uploaded, and bumping her role looked like the quick fix.*

The promotion itself adds nothing to her file access. For the Files API (in preview on self-hosted servers), `developer` and `user` follow one identical rule: a person reaches the files that they uploaded and the files of sessions that they can read, and nothing beyond those. As a `developer`, she would still miss a colleague's upload unless it's among the files of a session that she can read. Reach over every file belongs to administrators and to the server API key.